**The MCP tunnel OAuth method that changes `issuer`**

Every application that validates the `issuer` sees it change under one of Claude Enterprise's two MCP tunnel OAuth methods, and members who are already connected might have to reconnect. Under this method, the OAuth metadata documents carry two hostnames: browsers get one, and Claude gets a tunnel hostname. It is named split metadata. Use it if you can edit both documents, accept tunnel hostnames in them, have no clients on your network reading either one to sign in, and run an authorization server that doesn't add its own issuer to the sign-in redirect. Otherwise, use Tunnel OAuth configuration.